**Glossary: terms met while setting up Workload Identity Federation for the Claude API**

**Workload Identity Federation (WIF).** Authentication to the Claude API in which a workload swaps a JWT signed by its own identity provider for a short-lived Anthropic token.

**Provider tile.** A choice in the Claude Console's Connect workload wizard. Tiles exist for Kubernetes, Microsoft Entra ID, Google Cloud, AWS and GitHub Actions, and each one prefills the issuer URL pattern and the match fields that the provider's JWTs support. The wizard goes on to ask for issuer configuration, match conditions, and names for the service account and federation rule.

**Custom OIDC.** The wizard option for any standards-compliant provider that has no tile, such as Okta or SPIFFE.

**JWKS.** The issuer's public keys. Anthropic verifies an incoming JWT against them during an exchange.

**Match conditions.** The requirements that a federation rule places on a JWT. Anthropic checks these in addition to the JWKS.

**`POST /v1/oauth/token`.** The exchange endpoint. It accepts the JWT through the RFC 7523 `jwt-bearer` grant, and its response follows RFC 6749 §5.1. The Anthropic SDK calls it on your behalf, though you can issue the HTTP request yourself to debug or to work in a language without SDK support.

**`sk-ant-oat01-...`.** The form of the short-lived token Anthropic returns. It acts on behalf of the rule's target service account, a named non-human identity in your organization.

**`token_lifetime_seconds`.** A setting on the federation rule. The wizard's starting value is 600, whereas an API request that omits the field gets 3,600. The wizard value is adjustable.

**`oauth_scope`.** The scope granted to the minted token. The wizard prefills `workspace:developer`, which you can change if the workload needs another scope.